**Q: I'm new to the Long-Horizon Coding Agent demo and want to run it in my own AWS account. What is LEARNINGS.md for?**

LEARNINGS.md, in the GitHub repository anthropics/riv2025-long-horizon-coding-agent-demo, records the issues encountered and lessons learned when the project was deployed from scratch to a new AWS account and GitHub repository. Account numbers, resource IDs and repo names are replaced with placeholders such as `<ACCOUNT_ID>`, `<REGION>`, `<ROLE_NAME>` and `<GH_OWNER>/<GH_REPO>`, so the notes apply to any deployment. The file is meant to be used as a checklist when you fork the project for a new deployment.

Keep in mind that the repository was built for the AWS re:Invent 2025 demo and is now archived. It is no longer maintained, and its code is provided as-is for reference.